`BITMAPINFOHEADER` describes the RGB frame in the GDI rendering example that the partner-built Zoom plugin (in Anthropic's knowledge-work-plugins repository) gives for Zoom Video SDK raw frames on Windows. The example sets `biPlanes` to 1, `biBitCount` to 24 and `biCompression` to `BI_RGB`. For `biHeight` it uses `-height`, since a negative height makes the bitmap top-down.

```cpp
BITMAPINFO bmi = {};
bmi.bmiHeader.biSize = sizeof(BITMAPINFOHEADER);
bmi.bmiHeader.biWidth = width;
bmi.bmiHeader.biHeight = -height;  // Negative for top-down
bmi.bmiHeader.biPlanes = 1;
bmi.bmiHeader.biBitCount = 24;
bmi.bmiHeader.biCompression = BI_RGB;
```